**Q: Which tools in Voluum's Claude plugin start with "any_"?**

Six of them do, and all six follow the naming pattern `any_..._created`. The Claude marketplace listing for Voluum, the performance-marketing tracking and analytics platform, gives them as `any_affiliate_network_created`, `any_campaign_created`, `any_flow_created`, `any_lander_created`, `any_offer_created` and `any_traffic_source_created`. The middle of each name is a Voluum object type in the singular: affiliate network, campaign, flow, lander, offer and traffic source. Take care not to confuse them with the plugin's tools that begin with `create_`, such as `create_campaign` and `create_lander`, which are listed as separate entries.